**A company with both a Claude Enterprise and a Claude Console organization**

Employees work in claude.ai under a Claude Enterprise organization, developers call the API under a Claude Console organization, and finance wants one pipeline for both. The legacy Claude Enterprise report endpoints are the wrong base for it. The same request and parsing code can serve both organizations when it targets `/analytics/usage` and `/analytics/cost`, the beta Usage and Cost Analytics API, though the credential depends on the organization type. On the Enterprise side, finance also gains breakdowns by claude.ai project and project tag, as long as that organization has access to project tags.